What began as one file has become unwieldy for Mei, who builds a tool server for a travel agency's booking API. She wants a sensible way to split the code into folders.

The SDK v2 guide in Anthropic's mcp-builder skill proposes this layout for a TypeScript MCP (Model Context Protocol) server:

```
{service}-mcp-server/
├── package.json
├── tsconfig.json
├── README.md
├── src/
│   ├── index.ts
│   ├── api.ts
│   ├── tools/
│   └── constants.ts
├── scripts/
│   └── smoke.ts
└── dist/
```

`src/index.ts` holds the `createServer()` factory and transport selection. `src/api.ts` holds the upstream API client and error messages. In `src/tools/` there is one `registerXxxTools(server)` function per domain, so Mei's flights and hotels would each get one. `src/constants.ts` contains `API_BASE_URL` and `CHARACTER_LIMIT`. A self-check client lives in `scripts/smoke.ts`, and build output goes to `dist/` with entry point `dist/index.js`.